**Someone on my team says I need to write system prompt boilerplate for the wait tool, or strip out whatever the API injects. Which is it?**

Your code does neither for the text the API adds. With async tools on the Messages API, you declare the wait tool in `tools` so Claude can signal that it has nothing to do until a slow result arrives. When that tool is present, the Claude API might add a short paragraph to the system prompt on its own. Your application doesn't author that paragraph and doesn't parse it, and the same holds for the short text the API adds to running and late results.

The accounting differs between the two. The system prompt paragraph doesn't count toward input tokens, though it uses some of the context window. The text added to results does count toward input tokens.